# Worked example: a provisioning script with the Anthropic Go SDK

An administrator wants one Go program that creates a federation issuer, a federation rule and an external key, adds a workspace to a rule, and then reads everything back. All of these calls sit in the beta namespace `client.Beta.Organization` of anthropic-sdk-go. The params values below are declared empty and must be filled in, and error handling is omitted.

```go
org := client.Beta.Organization

var ip anthropic.BetaOrganizationFederationIssuerNewParams
issuer, err := org.Federation.Issuers.New(ctx, ip)

var rp anthropic.BetaOrganizationFederationRuleNewParams
rule, err := org.Federation.Rules.New(ctx, rp)

var wp anthropic.BetaOrganizationFederationRuleWorkspaceAddParams
ws, err := org.Federation.Rules.Workspaces.Add(ctx, federationRuleID, wp)

var kp anthropic.BetaOrganizationExternalKeyNewParams
key, err := org.ExternalKeys.New(ctx, kp)
```

Four POST requests go out. The first reaches /v1/organizations/federation_issuers and makes `issuer` a `*anthropic.BetaFederationIssuer`. The second reaches /v1/organizations/federation_rules and makes `rule` a `*anthropic.BetaFederationRule`. `Add` targets /v1/organizations/federation_rules/{federation_rule_id}/workspaces and produces `*anthropic.BetaFederationRuleWorkspace`. The last goes to /v1/organizations/external_keys and produces `*anthropic.BetaExternalKey`.

Reading back uses GET on the same paths. `Issuers.List` takes `anthropic.BetaOrganizationFederationIssuerListParams` and returns `*pagination.PageCursor[anthropic.BetaFederationIssuer]`. `Rules.List` takes `anthropic.BetaOrganizationFederationRuleListParams` and returns `*pagination.PageCursor[anthropic.BetaFederationRule]`. `Rules.Workspaces.List` needs the rule ID plus `anthropic.BetaOrganizationFederationRuleWorkspaceListParams`, and its result is `*pagination.PageCursor[anthropic.BetaFederationRuleWorkspace]`.

For the single external key, `ExternalKeys.Get(ctx, externalKeyID)` sends GET /v1/organizations/external_keys/{external_key_id}. If the key needs a change later, `ExternalKeys.Update` posts to that path with the ID and `anthropic.BetaOrganizationExternalKeyUpdateParams`. Both return `*anthropic.BetaExternalKey`, so they can reuse the `key` variable.